**Why a large image uses more tokens after moving to Claude Sonnet 5.6**

Send a 2,000×1,500 image to Claude Sonnet 5.6 and it takes roughly 2.5 times the tokens that it took on Claude Haiku 4.5, Claude Sonnet 4, Claude Sonnet 4.5 or Claude Sonnet 4.6. Those four models cap an image at 1,568 visual tokens and a long edge of 1,568 pixels. The newer model raises the token cap to 4,784 and the long-edge cap to 2,576 pixels. These two caps are its per-image limits.